A homework-help app on the Claude Messages API mixes easy vocabulary questions with hard physics problems in one long chat. The developer wants deeper work on the physics turns only. His workaround is to freeze one setting for the whole chat, because changing it earlier had wiped out his caching savings.

What hurt him was a change to the top-level effort, which shapes the rendered prompt and can invalidate all or part of the prompt cache mid-conversation. Effort also has a per-message form, and that form keeps the cache when effort changes.

A condition applies: this holds only on the models and `thinking` settings that accept per-message effort. He needs to confirm that his model and his `thinking` setting are among them before relying on it. After adopting it, he re-runs the cache health check and verifies that `cache_read_input_tokens` stays nonzero on the turns where effort changes.